**When a native MCP form is not enough**

A searchable list of 100+ items, image thumbnails or a file tree to preview before choosing, live-updating progress or streaming content, nested or complex data, and custom layouts, charts or maps all go beyond what MCP elicitation handles. Elicitation's native forms take only flat objects of primitive values. For these needs, or whenever data falls outside those schema limits, Anthropic's `build-mcp-server` skill says to escalate to the widgets built with the `build-mcp-app` skill.